**Q: I already know exactly which old Claude Code conversation I want. Can I skip the picker and jump straight to it?**

Yes. Give `claude --resume` an argument and the Claude Code CLI resumes that specific session directly. It accepts three kinds of argument:

```bash
claude --resume <name>
claude --resume <session-id>
claude --resume <transcript-path>
```

The first form takes the session's name, and the second takes its session ID. The third takes the path to the `.jsonl` transcript file in which the session is stored, and that path is an absolute one. Leaving the argument off opens the session picker instead.